Opus availability for on-demand compaction doubles between the two Microsoft Foundry offerings. Microsoft Foundry (hosted on Azure) lists Claude Opus 5.5, Claude Opus 5 and Claude Opus 4.8. Microsoft Foundry (hosted on Anthropic) lists the same three and adds Claude Opus 5.6, Claude Opus 4.7 and Claude Opus 4.6. On both, the feature is a beta of the Messages API: a request carrying the `compaction` parameter gets back a summary of the conversation in place of a reply.